Every request from a self-hosted Claude Managed Agents server is built for the model that the agent names, so an ID mapping has to point at that same model. A mapping is for a cloud account whose ID differs from the one the server sends. The Claude API ID goes on the left and the account's ID on the right, as in this Amazon Bedrock example, after uncommenting the provider sample's `model_id_overrides` lines:

```yaml
inference:
  provider: bedrock
  region: us-east-1
  model_id_overrides:
    claude-opus-5-6: us.anthropic.claude-opus-5-6
```